# Worked example: growing a one-field MCP elicitation form

A Model Context Protocol (MCP) server needs the user's GitHub username. The value is non-sensitive, which is the only kind of information that form-mode elicitation is meant for, so the server sends `elicitation/create` with `ElicitRequestFormParams` (specification 2026-07-28):

```json
{
  "mode": "form",
  "message": "Please provide your GitHub username",
  "requestedSchema": {
    "type": "object",
    "properties": { "name": { "type": "string" } },
    "required": ["name"]
  }
}
```

Of the three top-level fields, `message` and `requestedSchema` have to be there. The first describes the information being requested, and the second defines the form. The `"mode": "form"` line is optional, and `"form"` is the sole value that this type accepts for it.

The `name` property is the smallest valid `StringSchema`, because `type: "string"` is all that the interface demands. A string field can also use `title`, `description`, `minLength`, `maxLength`, `format` and `default`. This email input fills in each of them:

```json
{
  "type": "string",
  "title": "Display Name",
  "description": "Description text",
  "minLength": 3,
  "maxLength": 50,
  "format": "email",
  "default": "user@example.com"
}
```

Suppose that the server also wants a true-or-false answer. It adds a `BooleanSchema` property next to `name`. Here too `type` is the single required field, this time with the value `"boolean"`, and the optional fields are `title`, `description` and a `default` that must itself be a boolean:

```json
{
  "type": "boolean",
  "title": "Display Name",
  "description": "Description text",
  "default": false
}
```